**We're a state-owned enterprise, so I assume we count as a public body and can leave out registration details when applying from our vendor's link?**

That assumption is wrong. A government-owned or controlled lab, enterprise, or fund still provides its registration details in Anthropic's Verification Portal application, and so does a separate legal entity.

The adjusted requirements are these:

- **Public body:** adds a government web page that names it, and can skip the finance figure, majority owner, and registration details.
- **Private university:** adds an accreditation ID, and can skip the registration number.
- **Public university:** adds both the accreditation ID and the government web page, and can skip the finance figure, majority owner, and registration number.